A fast, exploratory check, like comparing this week's signups against last month's, is the kind of question suited to a dashboard built by Claude from connected company data. Deeper analysis belongs elsewhere: the recommended step is to send the dashboard on to a different tool and pick up the investigation in it. That is the intended scope of dashboards in Claude Data, available on Pro, Max, Ultra, Team, and Enterprise plans.